**Released holds: shown in the litigation-legal status report or dropped?**

The most recent ones are shown. The `/legal-hold --status` report in the litigation-legal plugin, part of Anthropic's claude-for-legal GitHub repository, closes with a section titled "Recently released." It lists the last 5 released legal holds together with their dates. A release is the step that closes a hold, usually when the matter closes. In the report template the section looks like this:

```markdown
## Recently released

[last 5 released holds with dates]
```

It comes after the "Active holds" table and the "Attention" section, and the template limits it to those 5 entries.